**Q: I keep running into the word "embeddings" and nobody explains it. What are they, in plain terms?**

A text embedding is a string of text turned into numbers. The embeddings guide in Anthropic's Claude Cookbooks repository (`third_party/VoyageAI/how_to_create_embeddings.md`) defines text embeddings as numerical representations of text strings, each given as a vector of floating point numbers. Once two pieces of text are in this form, you can measure the distance between their vectors, and cosine similarity is the popular way to do so. That distance tells you how related the two texts are. Smaller distances predict higher relatedness, so a pair of embeddings that sit close together points to a pair of texts that are closely related.